**Sending only two teams' traces to a pilot collector**

Hana is trialling a new tracing vendor with her search team and her support-bot team. The organization has a dozen Claude API workspaces, and her plan so far was to receive everything and filter out the other ten on the collector.

The Claude API can narrow the export at the start. A telemetry destination (beta) is a registered OpenTelemetry endpoint, created with `POST /v1/organizations/telemetry_destinations`. When its `workspaces.type` is `"include"`, it covers the workspaces on its list and no others.

Hana puts the two pilot workspaces on the list, and the other ten send nothing to this destination. A workspace created next month isn't covered either unless someone adds it to the list. The pilot workspaces can still feed an existing collector, because a workspace's spans go to every enabled destination that covers it.